Rosalind administers Claude for a logistics company. Her team keeps adding Plugins to one of the company's own plugin marketplaces, and she is tired of deciding who gets each new one individually.

The beta Organization endpoints of the Claude API let her decide once. She can first look up the marketplace by its ID, then send a `POST` to the same path to set its default installation setting, the setting that says which members a Plugin is for:

```
GET  /v1/organizations/plugin_marketplaces/{marketplace_id}
POST /v1/organizations/plugin_marketplaces/{marketplace_id}
```

Any Plugin in that marketplace that has no setting of its own takes the default as its organization-wide setting. That covers Plugins added later as well, so next month's uploads are handled without extra work. The update applies to the organization's own marketplaces.